**Q: I'm mapping Zoom meeting data into my own records. I believe the Zoom plugin's sample `getMeetingDetails` function hands back the host's email and the meeting password along with the join link. Is that so?**

Yes, all three are there. In the "Meeting Details with Event Subscription" guide of the partner-built Zoom plugin (`anthropics/knowledge-work-plugins`), `getMeetingDetails` fetches a meeting from the Zoom REST API and returns 13 fields from the response:

```javascript
return {
  id: meeting.id,
  uuid: meeting.uuid,
  topic: meeting.topic,
  type: meeting.type,
  status: meeting.status,
  start_time: meeting.start_time,
  duration: meeting.duration,
  timezone: meeting.timezone,
  host_id: meeting.host_id,
  host_email: meeting.host_email,
  join_url: meeting.join_url,
  password: meeting.password,
  settings: meeting.settings
};
```

The ones you named are `host_email`, `password` and `join_url`.